**Q: PHP and Ruby packages for the Claude API? Names and versions, please.**

The Anthropic PHP SDK is `anthropic-ai/sdk` on Packagist, and its latest version is `1.25.0`. Its design is built around value objects and the builder pattern. The Anthropic Ruby SDK is the `anthropic` gem on RubyGems, and its latest version is `2.25.0`. It offers Sorbet types and helpers for streaming. Watch the naming: the PHP package carries the `anthropic-ai/` vendor prefix, while the Ruby gem is simply `anthropic`. Both are official, general-purpose Messages API clients with built-in support for streaming, retries, error handling, and OpenTelemetry tracing.